Both Claude Opus 5.5 and Claude Opus 5.6 can produce output at up to 2.5x higher tokens per second on Claude Models on Google Cloud (Anthropic managed), whether called through Managed Agents or the Messages API. Claude Mythos 5.2 and Claude Fable 5.2 get that speedup on the same platform through the Messages API, and are not listed for Managed Agents. The feature behind this is fast mode, switched on with `speed: "fast"`.